**Q: I've had apps nag me forever about turning on recurring emails. If I say no to getting my report on a schedule, will this thing keep bringing it up?**

Under the report-pack skill in Anthropic's Small Business plugin, Claude is told to offer the recurring cadence only once and never to offer it again. The cadence is the schedule on which your report pack arrives, such as every Monday morning. That single offer comes after a run you found useful, not before, since the skill calls an earlier offer "a subscription pitch." If you say no, or say nothing, Claude is to drop it. If you say yes, the cadence is saved with the report definition in the `report-builder` skill, and scheduled runs carry no further cadence offer.